**`input_transformations` logging and request comparison**

`input_transformations` is the value to log when testing whether a harness edits earlier turns of a Claude Fable 5.1 conversation. Run a session with `prefix_mismatch_behavior: "drop_block"`, set under `thinking.block_binding`, which makes the Claude API drop thinking blocks that fail the prefix check because content before them changed. The setting requires the `thinking-binding-controls-2026-08-01` beta header. A second method is to capture the exact requests sent over a few normal turns and confirm that consecutive requests are the same up to the appended turns.